# Questions and answers: champions and super-users at Advantage Solutions

**How did Advantage Solutions test Claude before a wide rollout?**
The North American retail services company ran an executive-led pilot with 150 people. Anthropic's case study says the pilot validated Claude before it was scaled to thousands of users.

**Who built things with Claude?**
Business unit champions did, meaning employees who build Claude solutions for their own functions. Advantage activated more than 50 of them across finance, retail merchandising and other functions. Super-users also emerged quickly inside the pilot.

**What did the finance super-user automate?**
Ash Gupta, Director of Financial Planning and Analysis, had been spending about 10 hours every forecast cycle on slides, commentary and validation. He automated that assembly work in Claude, and the recurring weekly workload dropped to under 30 minutes. "Claude took all of that off our plate," Gupta said. "Now we're doing what finance is supposed to do: finding the insight and driving the decision."

**What came out of retail merchandising?**
One team member used Claude Code to build a dynamic store-routing model, which began as a weekend project. The model appeared in client pitches, and it was also being piloted to engage current clients and sharpen their retail execution strategy.

**Was the routing model a finished product?**
It was not finished when the case study was written. The model was a prototype, and Advantage was in the process of turning it into a deployable solution.